**Q: Our webhook consumer for Claude Managed Agents lists recent runs and guesses that the newest one matches the event. It feels fragile. Is there a proper way?**

There is, with no guessing involved. A `deployment_run.*` webhook event carries the ID of its run in `data.deployment_run_id`. A deployment run is the record, with a `drun_` ID, that Managed Agents (beta) writes for each attempt to trigger a scheduled deployment. Read that field and pass it to GetDeploymentRun:

```
GET /v1/deployment_runs/{deployment_run_id}
anthropic-beta: managed-agents-2026-04-01
```

Add your API key and `anthropic-version` header as usual. The record you get back holds either the `session_id` that the trigger created or an `error.type`. With the SDKs, use `client.beta.deployment_runs.retrieve` in Python or `client.beta.deploymentRuns.retrieve` in TypeScript.